**Design Note: The Infrastructure Behind an Enterprise Claude Cowork Deployment**

Claude Cowork executes multi-step knowledge work for a user, so its technical setup amounts to building delegation infrastructure. That infrastructure has three parts. Identity controls gate who may delegate work to Claude. Connectors, the links to apps and data sources, give Claude the tools for the work. Observability shows admins what is happening.

**Organizational structure.** The earliest structural choice is the org architecture: one org using role-based access controls (RBAC) and groups, parent-child, or multiple parents. Two inputs drive it, namely how many identity providers the company has and how much data isolation it needs. The result shapes all later setup and is challenging to change afterward.

**Execution location.** Where work runs depends on how a member reaches Cowork.

| Access path | Where work runs |
|---|---|
| Cowork as a separate option on an Enterprise plan | Locally by default on the user's machine, with code execution sandboxed in a kernel-isolated environment |
| Cowork on web or mobile | Anthropic's cloud |
| Unified Claude experience (Chat and Cowork together, on Enterprise plans) | Anthropic's cloud, for work that needs to run code or use files |

Because of the local default in the first row, Cowork's infrastructure requirements are different from those of claude.ai.

**Fleet and network readiness.** Endpoint and network issues cause deployment problems more often than anything else. The design should verify that required domains are on the allowlist, that devices meet minimum OS versions, and that any proxy or firewall rules let Claude Cowork traffic through.